**Agents love to announce success early. Is there a built-in quality check in Claude Managed Agents, or do I bolt on my own evaluator?**

A built-in one exists, and it is called an outcome. An outcome is a target result for a Claude Managed Agents session, and it comes with a rubric. A separate grader uses that rubric to check the agent's work, and the checking continues until the target is met. The grader being separate is the part that addresses your complaint, because the work is measured against the rubric by something other than the agent that produced it. For a data-migration session, for example, you would define the finished migration as the outcome's target.